**Thinking with tool use on the Claude API**

Thinking with tool use is the combination of Claude's reasoning feature and a tool loop, the repeated exchange in which Claude calls tools and the application returns results. Inside that loop the application sends thinking blocks back to the API. Assistant turns are returned as they were received, including any `redacted_thinking` blocks, and a thinking block must stay in the `assistant` message it came from. Rules for this combination also cover three further topics: changes made during a turn, tool choice, and where thinking appears.